The `availableModels` allowlist from Claude Code server-managed settings applies to Claude Tag in only some Enterprise organizations. Where it does, channel sessions in Slack run as the agent identity the organization provisioned, without the server-managed settings. Claude may decline a request in a channel to switch to a model outside the allowlist, though that check doesn't always run. One-to-one direct messages differ: for a member whose linked Claude account belongs to the organization, Claude runs on that member's own account, which receives the allowlist.